`installed_plugins.json` can appear right after the colon in Claude Code's `"<plugin>" was not uninstalled:` message, which comes from `claude plugin uninstall` or **Uninstall** in the `/plugin` **Installed** tab. That form points to a different cause than the form naming a settings file: `installed_plugins.json` holds content that the version of Claude Code you're running can't read.